# Troubleshooting: a structured outputs request is slower than usual on Claude Haiku 5.5

**Symptom.** A Claude API request with a JSON schema normally returns quickly on Claude Haiku 5.5, but some calls take noticeably longer. This entry applies equally to Claude Mythos Preview and to any other model numbered 5.5 or lower.

**Background.** These models rely on a grammar that the API compiles from your schema and caches automatically. Extra latency appears when the grammar has to be compiled, so check whether the slow call had a cached grammar available.

**Check 1: Is the schema new?** The first use of a specific schema adds latency while its grammar compiles. Subsequent requests with that schema are much faster.

**Check 2: Has the schema been idle?** The cache holds a compiled grammar for 24 hours from last use. A job that runs once a week falls outside that window each time.

**Check 3: Did a deploy change the schema structure?** Structural changes invalidate the grammar cache. If the release only reworded `description` fields, rule this cause out, because such edits do not invalidate it.

**Check 4: Does the tool list vary?** When one request uses both structured outputs and tool use, a change to its set of tools invalidates the grammar cache too. An application that adds or removes tools per call triggers this even with an unchanged output schema.

**Where to read further.** The "Schema compilation" part of the Structured outputs schema rules page describes only models later than Claude 5.5, so it does not explain latency on Claude Haiku 5.5. Its 429 error is the exception and applies to all models.